A reviewer at a moving company has answers ready to upload but can't decide on the folder. The general guide shows a short path, and the vendor of its inventory-estimate assistant is asked which one is right. The moving company hosts the Google Cloud Storage bucket itself.

In a customer-held Google Cloud Storage bucket for Enterprise Frontier Safeguards (EFS) on Claude Platform, folders sit one level deeper than other EFS pages show. The prefix is `<organization ID>/<user profile ID>/`, not `<organization ID>/`:

```
<organization ID>/<user profile ID>/review-responses/
<organization ID>/<user profile ID>/safeguards-data/slab/
```

Anthropic reads the customer's responses to Safety Cases from `review-responses/`, so the answers go under the longer path. The access that the moving company grants its reviewers uses the same longer prefix.